The ASM flattening map in the instrument-data-to-allotrope skill (Anthropic's Bio-Research plugin) assigns flat CSV columns to instrument and run metadata from hierarchical ASM JSON. In the `device-system-document`, `device-identifier` is written as `instrument_serial_number` and `model-number` as `instrument_model`. In the `measurement-aggregate-document`, `analyst` keeps its name and `measurement-time` is renamed `measurement_datetime`.

```
device-system-document.
  device-identifier              → instrument_serial_number
  model-number                   → instrument_model
  
measurement-aggregate-document.
  analyst                        → analyst
  measurement-time               → measurement_datetime
```